**I asked for today's Claude project usage and got an error, and last week's stored numbers have shifted a little since I pulled them. Is something broken?**

Both are expected with the Claude API's Get Chat Project Usage endpoint (`GET /v1/organizations/analytics/apps/chat/projects`, for Claude Enterprise organizations with a `read:analytics` key). It is not a real-time feed. Data typically becomes available with a 1-day lag, and the exact lag varies by query. When you request a date that is too recent, the error names the latest available day, so you can read that date from the error and retry with it.

Figures may also be revised by a few percent over the days that follow. If you store daily results, re-fetching recent days will pick up those revisions.